**Q: To answer a `zoom` call in Claude's computer use toolset, can I reuse my `screenshot` output? How do the two differ?**

They return different images. In `computer_toolset_20260801`, `screenshot` arrives with empty input (`{}`), and you send back the full display. A `zoom` call names an area with `region`, written `[x0, y0, x1, y1]` for the top-left and bottom-right corners:

```json
{
  "type": "tool_use",
  "id": "toolu_01Kf7k2WpB4zQx6sC9dR3hTf",
  "name": "zoom",
  "toolset_name": "computer",
  "input": { "region": [100, 200, 400, 350] }
}
```

Capture only that rectangle at full resolution. Then scale it to fit within your usual screenshot dimensions, preserving its aspect ratio. The purpose is to expose small text or dense UI that isn't legible in a downscaled full screenshot, so the capture needs the display's real detail.